**`modelsUsed` in the Claude Code `Agent` response**

`modelsUsed` is an array in the `tool_response` that a PostToolUse hook receives when a foreground call to the `Agent` tool, which spawns a subagent, completes. It lists the models that the subagent used, in order, with consecutive repeats collapsed into one entry. Claude Code sets the field only when the model was swapped mid-run.

```json
"modelsUsed": ["claude-sonnet-4-5", "claude-haiku-4-5"]
```